Who controls the DNS records? That question settles how a self-hosted Claude Managed Agents server should be configured for a Git host whose name resolves to a private address. If someone else manages them, refer to the host by IP address, both in repository URLs and in the `git.allowed_hostnames` list. If you manage them yourself, the hostname can be used: list it in `git.allowed_hostnames`, then add it, with no port, to `git.private_hostnames`.